After adding a new connector (DMS, document storage, Gmail, scheduled-tasks or CLM), a user of Anthropic's litigation-legal plugin can update the `## Available integrations` table in the practice profile CLAUDE.md without answering every setup question again. The command below re-scans the MCP connectors on hand:

```
/cold-start-interview --check-integrations
```

To repeat the full interview and overwrite the profile, the user runs this instead:

```
/cold-start-interview --redo
```

These are the two flags accepted by the `cold-start-interview` skill in the anthropics/claude-for-legal repository.